Subagent turns get slots of their own on a self-hosted Claude Managed Agents server that uses `store.backend: postgres`. A default server has 32 of these on top of its 128 regular turn slots. The 32 is one quarter of 128, and the reserve has a floor of `4` when the regular limit is small. Workflow agents count against a separate limit that matches the regular one in size. All three numbers follow from one setting, `scheduler.max_concurrent_turns`.